**Spellings of the `types` event filter in Claude Managed Agents**

The `types` filter restricts a listing of past events in a Claude Managed Agents (beta) session to specific event types. Its name depends on the interface you call from:

| Interface | Filter name |
|---|---|
| Python SDK | `types` |
| curl | `types[]` |
| CLI | `--type` |
| C# SDK | `Types` |
| Go SDK | `Types` |

The CLI flag is singular, while the other forms are plural, and the curl form ends in square brackets.